Late on a release night, Noor's Claude Code session shows an error message she can't find explained anywhere. She has restarted her laptop twice and is about to reinstall everything.

Two lookups are worth doing first, for any Claude Code error that isn't documented or whose suggested fix didn't help. The status page at status.claude.com shows active incidents, so she can see whether one is under way. The second place is the Claude Code repository on GitHub, where she can search existing issues for the wording of her error:

```text
https://github.com/anthropics/claude-code/issues
```

If neither turns anything up, Noor can run `claude doctor` from her shell for a read-only diagnostic of her installation. She can also run `/feedback` inside Claude Code to send the transcript and a description to Anthropic, which requires authentication.